**When sessions can reach the Agent Proxy but the Claude Code runner can't**

An `--exec-path` program may give sessions a network route to the self-hosted Agent Proxy, or trust in the proxy's listener certificate, that the runner process itself doesn't have. That is the one case in Claude Code self-hosted environments (Team and Enterprise public beta) for skipping the runner's reachability check:

```bash
export SELF_HOSTED_RUNNER_SKIP_AGENT_PROXY_CHECK=1
```

With this set, registration happens directly, which means the runner must be able to reach the Anthropic API itself. The proxy remains necessary for sessions and for any HTTPS clone made without `--use-anthropic-git-proxy`.